To have Claude Code use the same model without passing a flag or environment variable at each launch, put the choice in your settings file. The value can be a model alias such as `opus` or a model name, and the top-level key that holds it is `model`. The following file allows a lint command and selects Opus:

```json
{"permissions": {"allow": ["Bash(npm run lint)"]}, "model": "opus"}
```